To get a particular set of Anthropic's skills into Claude Code by browsing, a user first selects `Browse and install plugins`. The next choice is `anthropic-agent-skills`, followed by either `document-skills` or `example-skills`, and the final selection is `Install now`. These steps come after the GitHub repository anthropics/skills has been registered as a Claude Code Plugin marketplace.